**Q: So I've been staring at an empty panel all afternoon where my Zoom App should be. I figured I'd just open it in a regular browser tab to test, since a Zoom App should run there like any other web page, right?**

No, that is one of the usual causes of the problem. The Zoom Apps SDK forum checklist in the partner-built Zoom plugin for Claude says that trying to run the app in a normal browser needs preview/demo mode.

Under "App won't load / blank panel", the checklist names three most common causes. One is the normal-browser case you describe. Another is that the app's domain is not in the Marketplace allowlist. The third is blocked mixed content or missing HTTPS in the dev tunnel.